Ten minutes before the morning meeting, Nadia's head of research asks whether an airline's results alter the investment case or can be ignored. She needs a short written answer.

Step 5 of the `model-update` skill in Anthropic's `anthropics/financial-services` repository, "Summary & Action", calls for one paragraph on what changed, why, and what it means for the stock. It also asks, "Is this a thesis-changing event or noise?" A thesis is the argument behind a view on the stock.

The step then turns to the rating and price target. It covers whether to maintain or change the rating, the new price target with its methodology if the target changed, and the upside or downside to the current price. The repository's README states that its agents do not make investment recommendations and that every output is staged for human sign-off, so Nadia reviews the draft.